**We use server-side tools, and one API call can loop through several model turns. How do we work out how big the context got by the end?**

Look at the entries with `type: "message"` in `usage.iterations`, returned by the beta Messages API (`POST /v1/messages`). Each of them stands for one model sampling iteration, for example one turn of a server-side tool use loop, and carries that iteration's own token counts and cache statistics.

Calculate the context window size from the last `message` entry. Reading the `message` entries in sequence shows how tokens accumulated as the loop went on. Select by type instead of simply taking the final item, because a `compaction` entry can come last and must not be used for context size.